When does a subagent, an agent running in its own session thread, have to wait for your client before it runs a tool? In a multiagent session of Claude Managed Agents, which is in beta, there are two cases. One is a call that the server evaluated without reaching any determination, which arises under the `auto` permission policy. The other is a call governed by the policy that asks your client for permission, named `always_ask`.